A business analyst at a publishing house is building a dashboard for an AI trial. Her boss asked two questions: are people using it, and do they like it? Anthropic's Enterprise AI Transformation Guide treats these as two of its four dimensions of pilot success metrics. Adoption metrics track how many users engage with AI tools and how frequently they use them; the guide's examples are daily active users, feature utilization rates, and session frequency across different departments. Satisfaction scores capture user experience and identify areas needing improvement, through Net Promoter Scores (NPS), task difficulty ratings, and willingness to recommend the tool to colleagues. She can answer the first question with the adoption numbers, split by department, and the second with the satisfaction scores. The other two dimensions in the guide are efficiency and quality.